To have earlier Claude Academy courses count toward an organization, a learner selects them individually from a confirmation list, and no transfer happens until that confirmation is given. The personal account must use the same email address as the company sign-in. The choice affects visibility: anyone who can view the organization's reports will then see those courses along with progress and dates, while quiz scores stay unshared. One place to start is the banner on the Your learning page, which counts the courses attributed elsewhere.